Easy clues and fiendish cryptic ones arrive in the same session of a crossword-hint app, and its maker wants Claude to work harder only on the hard ones. The worry is that adjusting this between turns might break a conversation that already holds thinking blocks.

The Claude API control is `output_config.effort`. On models with preserved thinking, a change of effort level leaves thinking blocks valid, so they can still be sent back.

Prompt caching is where the change can cost something. A different effort value can invalidate the messages cache, and on some models it invalidates the tool and system caches as well. If cache hits matter more than per-clue tuning, the app can pick one level per session. One variation is harmless: sending the default effort value explicitly is equivalent to omitting the field, so alternating between those two forms is no change at all.